**Claude Code keeps answering "Browser extension is not connected" whenever I ask it to open a page. Can someone give me the fix in order?**

Begin with the sign-in. The Claude in Chrome extension must use the same claude.ai account and the same organization as Claude Code; `/status` lists Claude Code's organization in its `Organization` row. Next, restart both Chrome and Claude Code, and reconnect from the prompt:

```text
/chrome
```

Should the error remain and your organization use IP allowlisting, the allowlist may be rejecting the connection to `bridge.claudeusercontent.com`. Leave logging out of the extension for last, because doing so loses its saved shortcuts and scheduled tasks.